**Q: Another team at my company already uses self-hosted Claude Managed Agents. Must I file a separate request to get in?**

That depends on whether you belong to the Claude Console organization that has access. If you are a member, sign in to the Claude Console at https://platform.claude.com and switch to that organization.

If you aren't part of an organization that already has access, contact your Anthropic account team. Access to self-hosted Claude Managed Agents is granted on request, and the account team is where that request goes.